`mcp-tunnel` is the name that Helm commands use, together with `values.yaml`, when you remove a Claude Enterprise MCP tunnel. An install that has another install name puts that name in place of `mcp-tunnel` in each of its steps and commands. Docker Compose commands run in the install's deployment directory. Argo CD and `kubectl apply` installs, Kustomize included, follow the Helm instructions wherever their tool has none of its own. These rules hold unless a step says otherwise.